**Which files does subpoena-triage read?**

Three inputs feed the subpoena-triage skill in the litigation-legal plugin of anthropics/claude-for-legal. The first is the subpoena itself, which the user supplies by path or drops into the session. The other two sit in the plugin's config directory:

```
~/.claude/plugins/config/claude-for-legal/litigation-legal/matters/_log.yaml
~/.claude/plugins/config/claude-for-legal/litigation-legal/CLAUDE.md
```

`_log.yaml` is the matter log, and Claude uses it to look up related matters and check legal hold status. From `CLAUDE.md`, Claude takes the landscape (the regulators the company deals with), the house privilege conventions and the escalation norms.